Delegation inside Claude Code can begin without anyone asking for it, or it can be steered by the user. A user may give explicit direction, or may define a reusable specialist to which Claude hands work automatically. Claude Code also frequently starts such helpers by itself for assigned tasks, Anthropic says. In each case the helper is a subagent, an isolated Claude instance that returns only its result.